**Recovering without involving the customer**

When a linked customer's access token is rejected by the Claude API, your app can often repair things alone, either by picking up the most recent token it holds or by refreshing the OAuth tokens. Sending the customer through linking again is reserved for cases where that can't work: an **Unlinked** profile, a missing refresh token, or a refresh answered with `invalid_grant`. This guidance applies to the 401 `authentication_error` in the linked billing beta.